At a community college, a developer called Tom wants the course page to react to what happens during an embedded Zoom lecture. A colleague handed him listening code from an older project, but that project showed the meeting as a full page, and Tom's meeting sits in a panel.

The difference matters because the two views of the Zoom Meeting SDK for Web handle events through different methods. According to the zoom-meeting-sdk-web skill in the partner-built Zoom plugin (anthropics/knowledge-work-plugins), Client View, the full-page option built on the `ZoomMtg` object, uses `inMeetingServiceListener()`. Component View, the embeddable option whose client comes from `ZoomMtgEmbedded.createClient()`, uses the pair `on()` and `off()`.

The colleague's code calls `inMeetingServiceListener()`, which marks it as Client View code. Since Tom's panel is Component View, he rewrites the event handling with `on()`/`off()`.